**Troubleshooting: no sampling parameters in the code, yet the watermark is in doubt**

*Situation.* A team calls Claude Sonnet 4.5 through a framework and needs the output to carry Anthropic's text watermark, the mark that identifies text from supported Claude models as AI-generated. A search of the application code finds no `temperature`, `top_p`, or `top_k`, and the team wants to know whether that settles the matter.

*Why it doesn't.* Frameworks and client libraries might set these three sampling parameters on the developer's behalf. On Claude Sonnet 4.5, a request that gives any of them a non-default value might return unwatermarked text. The same holds for Claude Opus 4.6, Claude Sonnet 4.6, Claude Opus 4.5, Claude Haiku 4.5, and Claude Opus 3 (model access on request).

*What to check.* Read the framework's settings first, then examine the request body that it sends to Claude. If `temperature`, `top_p`, or `top_k` appears, remove it. To confirm that the model and platform in use are covered at all, consult Anthropic's support article "How Claude marks AI-generated content", which lists both. For background on the watermark, read the Anthropic news post "How Claude's text watermark works".

*What not to check.* Scanning the response for invisible characters or extra tokens will reveal nothing about the watermark, since it adds neither. An output with no hidden characters is therefore no evidence that the watermark is missing.